**In my Messages API trace, `web_search` sits under the code execution tool's span and not under `anthropic.messages.create`. Is that a bug?**

That nesting is intended. A tool span from the Claude API normally has as its parent the `anthropic.messages.create` span for the request in which the API runs the tool. The exception is a tool use triggered by code that another tool runs: the parent is then that other tool's span, and on the Messages API that tool is the code execution tool. An API tool span's children in OpenTelemetry are the steps within the tool use. Your `web_search` span is one example, and the MCP client spans for an MCP tool's call are another.